Anyone looking up the OAuth scope for listing the flows of Zoom Contact Center closures will find transposed letters in the Zoom plugin's granular scopes reference, which prints it as `contact_center:read:clousre_hour_flow:admin`. The neighbouring closure scopes use the ordinary spelling. Closures' queues come under `contact_center:read:closure_hour_queue:admin`, the list of closures under `contact_center:read:list_closure_hours:admin`, and creating, getting, updating or deleting a closure set under the matching action on `closure_hour`, such as `contact_center:delete:closure_hour:admin`.